**A `stop_reason` handler for structured outputs in Python**

This `handle_message` function for the Anthropic Python SDK and Claude Opus 5 retries a cut-off reply with a higher `max_tokens`, parses JSON only on `end_turn`, and sends anything else to a person. `send_worker` and `send_to_manager` are the app's own functions. API errors such as a rate limit error aren't covered and need separate handling so that no message gets lost.

```python
import json
import anthropic

client = anthropic.Anthropic()
SCHEMA = {
    "type": "object",
    "properties": {"unit": {"type": "string"}, "summary": {"type": "string"}},
    "required": ["unit", "summary"],
    "additionalProperties": False,
}


def ask_claude(message, max_tokens):
    return client.messages.create(
        model="claude-opus-5",
        max_tokens=max_tokens,
        messages=[{
            "role": "user",
            "content": f"Write a repair ticket for this message: {message}",
        }],
        output_config={"format": {"type": "json_schema", "schema": SCHEMA}},
    )


def handle_message(message):
    response = ask_claude(message, max_tokens=4000)
    if response.stop_reason == "max_tokens":
        response = ask_claude(message, max_tokens=16000)

    if response.stop_reason == "end_turn":
        text = next(b.text for b in response.content if b.type == "text")
        send_worker(json.loads(text))
    else:
        send_to_manager(message)
```